# Design note: tool use overhead on Claude 4 through 4.6 models

An application that calls older Claude models with tools needs two facts per model: how many tokens the tool use system prompt takes, and whether the model is retired. The tool use system prompt is the text the API includes automatically when a request uses `tools`, and its size varies with `tool_choice`.

**Counts.** Claude Opus 4.6 and Claude Sonnet 4.6 share one pair: 497 tokens when `tool_choice` is `auto` or `none`, and 589 when it is `any` or `tool`. One token lower sit Claude Opus 4.5, Claude Sonnet 4.5 and Claude Haiku 4.5, with 496 and 588. Claude Opus 4.1, Claude Opus 4 and Claude Sonnet 4 use 313 tokens for `auto` or `none` and 315 for `any` or `tool`, a gap of only 2 tokens.

**Availability.** Four of these models are retired, each with a platform exception:

* Claude Opus 4.1 is retired except on Claude Models on Google Cloud (Google managed) and Bedrock.
* Claude Opus 4 is retired except on Claude Models on Google Cloud (Google managed).
* Claude Sonnet 4 has the same single exception, Claude Models on Google Cloud (Google managed).
* Claude Sonnet 4.5 is retired except on Amazon Bedrock (bedrock-runtime).

**Handling requests without tools.** All of the counts above presume that one tool or more is supplied. A code path that sends no `tools` with a tool choice of `none` adds 0 system prompt tokens, so a cost estimator should treat that path separately from a path that supplies tools and sets `none`.